A folder of volunteer shift logs sits on Tom's laptop, and the quarterly summary for his animal shelter is still unwritten. He would rather give the whole job to an assistant than trade messages back and forth about it.

Claude Cowork is the Anthropic product to look at. Anthropic's webinar "Cowork for Nonprofits" describes Cowork as "Claude you can hand off work to, not just chat with." The handoff starts with two actions from the user: describe what is needed, and point Cowork at the source material. For Tom, the description would be the summary he wants, and the material would be his shift logs.

"Cowork for Nonprofits" is an on-demand webinar, listed at claude.com/resources/nonprofit under the tags Claude for Nonprofits and Claude Cowork.